**Claude Team and Enterprise plans compared: where role permissions differ**

Both plans use the User, Admin, Owner and Primary Owner roles, but the same role does not carry identical permissions on each.

| Permission | Team plan | Enterprise plan |
|---|---|---|
| View usage analytics | Owner, Primary Owner | Admin, Owner, Primary Owner |
| Prioritized Support routing | Not available | Owner, Primary Owner |
| Request data exports | Primary Owner | Primary Owner |
| Request Primary Ownership transfers | Primary Owner | Primary Owner |

Usage analytics is the row that changes what an Admin can do. An Enterprise Admin can view analytics and a Team Admin cannot, while Users are excluded on both plans. Prioritized Support routing exists only on Enterprise, where Owners and the Primary Owner receive it and Admins and Users do not.

Enterprise also has four security and data controls that apply to that plan only: managing SSO (single sign-on) and authentication, requesting audit logs, managing data retention controls, and managing feedback settings. Owners and the Primary Owner hold all four, and Users and Admins hold none. Audit logs and data exports are easy to confuse. An Enterprise Owner can request audit logs, but a data export request must come from the Primary Owner on either plan.

One rule about the Primary Owner is the same on both plans: the role can be held by a service account that isn't tied to an individual user.